A bicycle-repair chat widget opens each request to Claude Opus 5.5 with the same block of text. On the premium tier that block is a long service manual, and on the free tier it is a 300-token greeting. The developer is tired of paying full input price for words that never change.

Prompt caching fits the premium tier. On Claude Opus 5.5, writing to the cache costs $5 per million tokens (MTok) for the 5-minute cache or $8 / MTok for the 1-hour cache. Reading from it costs $0.20 / MTok, which is 5% of the $4 base input price. A write costs more than ordinary input, and the saving comes from the reads.

The free tier cannot use it. The minimum cacheable prompt length on Claude Opus 5.5 is 512 tokens, and the 300-token greeting falls short.